The ticket from a piano-rental company's Claude organization Owner has a single question for the engineer: one secret or two? The engineer is connecting the company's instrument-inventory server to claude.ai.

For a Claude Enterprise MCP tunnel, the answer follows from the certificate option for the proxy (`mcp-proxy`). The engineer checks the options in this order and stops at the first match:

1. **Your own server certificate**, when the certificate authority (CA) key must stay out of the deployment.
2. **Your own CA**, when the deployment can't have a setup token or access to `api.anthropic.com`.
3. **Setup token**, when neither of the others fits.

Options 1 and 2 are together called "your own certificates". With either one, the Owner skips the setup token and creates only the connect token. With option 3, both tokens are needed. Telling the Owner which case applies is the engineer's job.